A bookkeeper at a small landscaping firm has heard that Claude sometimes hands a conversation to a weaker model, and she wonders whether her invoice reconciliations and client emails will be interrupted. That is unlikely. Most requests sent to Claude Opus 5.6, Opus 5.5 or Opus 5 don't encounter fallback safety interventions at all.

The interventions apply to a narrow set of higher-risk requests, which get one of two outcomes. Some fall back, meaning that Claude re-runs the request on a less capable model in the same conversation. Others are blocked directly. Anthropic designed it this way so that it can keep supporting everyday work while limiting the risk of misuse. If her main conversation ever does switch models, she will see a notice, and the response will be labeled with the model that answered.